A technology analyst keeps a calendar of vendor launches for her newsletter readers. She wants to enter one date for Anthropic's plan to let customers hold safety monitoring records in their own cloud, and she cannot settle on which day to pick.

A single date would misrepresent the plan. The offering is Enterprise Frontier Safeguards (EFS), and it rolls out in phases beginning in Fall 2026. Her entry should mark Fall 2026 as the start of a phased rollout.

EFS joins automated safety monitoring with the option of keeping retained monitoring data in customer-controlled cloud infrastructure, and it is meant for organizations whose privacy or regulatory obligations make Anthropic-held retention difficult. As a transition to EFS, eligible customers receive a limited-time option to use zero data retention (ZDR) with Claude Fable 5.2, Fable 5.1, and Fable 5 for their own internal business applications.